**I have real Claude usage measurements now. Why would I still need to read the application code to estimate caching savings?**

Because the measurement can't tell you which tokens are cacheable. The `uncached_input_tokens` figure lumps together two kinds of input: a stable prefix that is shared and byte-identical across requests, and payload unique to each request. Prompt caching can reprice the first kind and can never cache the second. A profile of the code shows how requests are assembled, which lets you separate the two. Blend that profile with the measured figure, then reprice only the stable prefix at the cache-read rate for your Claude model, which differs by model and is on the Pricing page. The result is the caching savings ceiling, the most caching could save.